**Vapi and the activation problem**

Vapi is a North American software startup that offers an enterprise platform for building, deploying and managing AI voice agents, which handle real customer calls without a human on the line. The platform is API-native and exposes more than a dozen configuration points, ranging from audio ingestion and endpointing to tool-call structure and fallback logic. Claude's customer case study of Vapi explains that the use cases demand this depth: a healthcare company handling 250,000 monthly patient calls and a labor marketplace screening 50,000 applicants a month have almost nothing in common architecturally, yet both run on Vapi.

The same depth held back new users, and Vapi saw strong signups but soft activation. CEO and co-founder Jordan Dearsley said a technical user could reach a prototype in a day or two. "If you were not, you were either in a support channel, a sales conversation, or you logged out," he said. The company set a goal of taking a non-technical user from signup to a working voice agent in under 30 minutes through natural language alone.

Its answer was Composer, a Claude-powered AI agent that lets anyone create voice agents by conversing with it. Claude has a tool suite that mirrors the full Vapi API and chooses which tools to invoke. Any action that mutates state passes through an approve/deny flow.

The case study measured the effect in call minutes. Compared with users who didn't engage Composer, its users were 2x more likely to reach 10 call minutes, the definition of initial activation, and nearly 3x more likely to reach 100 call minutes, Vapi's milestone for sustained usage. Those who turned to Composer after a failed first call were 3x more likely to reach deep activation rather than churning.